Five resumes, then an exception: that is a bounded way for Python code to finish Claude API turns interrupted by the iteration limit on server-side tools such as web search. Run it immediately after each request, so that other `stop_reason` branches never see a paused turn. Add `container=<last container.id>` to the call once any response has carried a container. The condition being tested is `pause_turn`.

```python
for _ in range(5):  # cap the resumes to prevent infinite loops
    if response.stop_reason != "pause_turn":
        break
    messages.append({"role": "assistant", "content": response.content})
    response = client.messages.create(
        model="claude-opus-5-6", max_tokens=16000, messages=messages, tools=tools
    )
if response.stop_reason == "pause_turn":
    raise RuntimeError("giving up: turn still paused after 5 resumes")
```